**The `oc-status/` Folder in the Litigation Counsel Plugin**

Anthropic's claude-for-legal repository on GitHub includes the Litigation Counsel Plugin (`litigation-legal`), built for in-house counsel who own many matters at once, most of them run by outside firms. One of its commands, `/litigation-legal:oc-status`, drafts weekly emails asking outside counsel (abbreviated OC) for status, and its output is kept in a folder named `oc-status/`.

The folder is organized by run. Each run writes to a subfolder named for the day, and that subfolder holds one markdown email draft for every matter drafted, named after the matter's slug (its short identifier), along with a `_summary.md` file:

```
oc-status/
├── _README.md                       # this file
└── [YYYY-MM-DD]/
    ├── _summary.md                  # what ran, what was skipped and why
    ├── [slug-1].md                  # one email draft per matter
    ├── [slug-2].md
    └── ...
```

A second copy of the drafts can exist outside the folder. When the Gmail MCP, the MCP server that connects the plugin to Gmail, is authenticated, the command also creates Gmail drafts in the user's inbox. The two outputs have distinct roles: the markdown files are the persistent record, while the Gmail drafts are the action layer. The Gmail MCP server is not bundled with the plugin and has to be configured in the user's environment.

Old dated folders accumulate over time. According to the folder's README, nothing needs them after outside counsel has responded and the matter history has been updated, and folders older than 30 days can be deleted.